A console tool that follows a Claude Managed Agents session usually needs the agent's words and can pass over other event types. Getting them in Java takes three steps: pick out the events that are agent messages, walk each message's content blocks, and print the blocks that contain text. The Anthropic Java SDK's beta event type supports this with the pair `isAgentMessage()` and `asAgentMessage()`. The `for` loop over the stream works on SDK 3.3.0 and later.

```java
try (var stream = client.beta().sessions().events().streamStreaming(session.id())) {
    for (var event : stream) {
        if (event.isAgentMessage()) {
            event.asAgentMessage().content().forEach(block ->
                block.text().ifPresent(textBlock -> System.out.print(textBlock.text())));
        }
    }
}
```